**Q: I left `tools` off my subagent because I wanted it to have no tools at all. Also, do I list skills there? (TypeScript Agent SDK)**

Leaving it off does the opposite of what you intended. In an `AgentDefinition`, the type that configures a subagent in the TypeScript Agent SDK, `tools` is an optional array of the tool names the agent can use. With the field omitted, the agent inherits every tool available to subagents. To narrow the set, list the tool names you want it to have.

Skills have their own field. To preload them into the agent's context, put their names in the `skills` array:

```typescript
const writer = {
  description: "Use this agent to draft release notes",
  prompt: "You write concise release notes.",
  skills: ["release-notes"]
};
```